**Read, rename, create, change status: which of these can the Claude Admin API do with API keys?**

Three of the four. The Admin API, which manages an organization's members, workspaces, invites, and API keys programmatically, can read existing keys, rename them, and change their status. It can't create a key.

New API keys come from the Claude Console, so a key has to exist already before the Admin API has anything to act on. In practice, a script can audit your keys, check each one's `expires_at`, give them meaningful names, and change their status, while issuing a key remains a Console task.